Minutes Conversation Memory, a plugin in the Claude marketplace, offers dictation that types straight at the user's cursor, running on the same local engine that the plugin uses for transcription. It also offers live sessions. When the user stops a live session, it is promoted into a meeting that is summarized and diarized, meaning the speech is labeled by speaker.